Hana installed an add-on package on her laptop and used it happily all week. When she started a session in the cloud, it was gone, and her coworker on Windows couldn't find any such packages in his WSL session. Both symptoms match how Claude Code plugins, the reusable packages of skills, agents, hooks, MCP servers, and LSP configurations, behave in the Code tab of the Claude Desktop app. A plugin can be scoped three ways: to her user account, to a specific project, or local-only. Plugins installed on her computer at user or local scope aren't available in cloud sessions, which explains the first problem; using one there follows a separate cloud session install procedure. Her coworker's case is different, since WSL sessions don't have plugins at all.